The monthly review is tomorrow, and a demand generation manager has to report which posts did well, whether the audience grew, and how the company's LinkedIn accounts are trending. Her team publishes through Ordinal, a social media platform for business-to-business teams.

With the Ordinal connector, Claude can pull analytics from inside her Ordinal workspace. The Claude marketplace listing names three kinds: post performance, follower growth, and LinkedIn account trends. Those match her three questions, so she can ask Claude for each in the conversation. Claude signs in through her Ordinal account and acts only on workspaces that she already has access to.

The connector's tools include one named for analytics:

```
ordinal_get_analytics
```